**Briefing: Access Controls and Tools in the Maven Bio Plugin**

**What it is.** Maven Bio appears as a plugin in the Claude marketplace, where its listing presents it as covering biopharma catalysts, pipelines, trials and deals, together with the citable primary sources behind them. It runs through an MCP (Model Context Protocol) server, which exposes a set of tools to Claude.

**Sign-in and limits.** The listing states that users sign in with OAuth 2.1 against their existing Maven Bio identity. It also makes three claims about the server: every call is authenticated, access is enforced as read-only, and response limits are enforced.

**Tool inventory.** Sixteen tools are listed:

- aggregate_records
- fetch_related
- get_artifact
- get_deals
- get_financials
- get_financings
- get_monitors
- get_recent_events
- list_artifacts
- match_entity
- read_document
- research_bio_evidence
- research_entity
- research_landscape
- search_documents
- search_entities

**Monitoring.** One capability the listing names is proactive monitoring of opportunities. The signals involved are FDA actions, trial readouts and press releases. A monitor tracks a set of entities, and its signals are scoped to those entities rather than to the whole industry. Each signal carries its source, so a reader can see where a reported FDA action or readout came from.